A school district's technology coordinator has been emailing plugin folders to teachers because their computers have no git installed and they have no accounts on any code host.

Claude Code's `archive` source suits this case. A marketplace entry with that source is a zip downloaded over HTTPS, so a teacher needs neither `git` nor an account, only network access to the URL. The coordinator puts the zip on a web server and lists it as an `archive` entry in `marketplace.json`. Serving the catalog itself as a `marketplace.json` URL keeps git unnecessary for that step too.

He should pin each archive with `sha256`, which makes Claude Code refuse a download whose content has changed. The zip can be at most 256 MiB.